To learn whether old search results are really being removed, Lucía logs her legal-research agent's token count before and after each turn and subtracts. New results arrive at the same time, so the arithmetic tells her little.

The Claude API reports the answer directly. With tool-result clearing enabled (the `clear_tool_uses_20250919` edit, sent with the beta `context-management-2025-06-27`), older tool results are replaced with placeholders on the server. When clearing fires, the response includes the field `context_management.applied_edits`, which shows how many tool uses were cleared and how many tokens were freed.

Lucía can log that field in place of her own estimate. It also makes tuning concrete: she can run the same task with different `trigger` and `keep` values and observe the effect of each configuration.